spec-remove is the skill in the SpecSheriff plugin that takes SpecSheriff out of a repository. The Claude marketplace listing describes it as the reverse of spec-init, the skill that sets a repository up. It removes the git hooks, the plugin declared for every clone and the settings. The specification itself is left as it is.